**Q: Say a `/math-proof:siege` query gets cut off, gets re-run, and the second worker is cut off too. Is one of those drafts thrown away?**

Both are kept. Under the math-proof plugin's `/math-proof:siege` skill, a query whose worker is cut off twice keeps the status "partial", which marks work that was started but never finished. The bookkeeping script saves the longer of the two unfinished files as `DIR/{Q}.partial.md` and places the other beside it as `DIR/{Q}.partial.prev.md`, where `DIR` is the run directory and `{Q}` is the query stem. For `round2_q3`, the folder would hold `round2_q3.partial.md` and `round2_q3.partial.prev.md`. Length decides which file gets the main name, not which attempt came later.